**Splitting upload and request across two jobs (Claude Files API, C#)**

A newsletter service receives a PDF in the morning and has Claude summarize it in an evening batch. The Claude Files API fits this split, because a document is uploaded once and a Messages request later names it by ID. Both jobs use the Anthropic C# SDK, 12.41.0 or later, with no beta header.

The morning job calls `client.Files.Upload` and records two properties of the `FileMetadata` that it gets back: `ID` and `ExpiresAt`. The evening job receives the ID as a string, `fileId`, and builds a user turn from a document block and a text block:

```csharp
var message = await client.Messages.Create(new MessageCreateParams
{
    Model = "claude-opus-5-6",
    MaxTokens = 1024,
    Messages =
    [
        new UserMessageParam
        {
            Content = new List<ContentBlockParam>
            {
                new DocumentBlockParam { Source = new FileDocumentSource { FileID = fileId } },
                new TextBlockParam { Text = "Summarize this document." },
            },
        },
    ],
});
```

The gap between the jobs matters if the upload sets `ExpiresInSeconds` on `FileUploadParams`. That clock starts in the morning, at upload, and the evening job has no way to reset it. An upload at 08:00 with the minimum of 3,600 seconds expires at 09:00, and a 20:00 request that references the file then fails. A value of `86400` covers the gap and stays well below the 90-day maximum of 7,776,000 seconds.

The recorded `ExpiresAt` tells the evening job what deadline applies. When it is `null`, the file was stored with no expiry.